**My OS flips to dark mode in the evening. Do I have to switch Claude Code's theme by hand every time?**

Not if your terminal follows the OS change. Run `/theme` in Claude Code, or open the theme picker in `/config`, and select the auto option. Auto detects whether the terminal's background is light or dark, so the Claude Code theme tracks OS appearance changes whenever the terminal does.

That condition matters, because what auto detects is the terminal background. If your terminal application switches from light to dark along with the OS, Claude Code's theme follows it. Claude Code doesn't set the terminal's color scheme, so getting the terminal to respond to OS appearance is something to handle in the terminal application.